### The cheaper cell passed, but it isn't cheaper

*Post-cleanup retest on our Claude app: the lower-tier model now passes the eval, yet its measured cost is above our current setup's. Promote it? Try more combinations?*

Neither. The retest that follows prompt tuning in a cost-reduction search has two outcomes only. If the cell (a model paired with an effort level) passes at a cost under the incumbent's, it becomes the configuration that the final confirm run tests. In every other case the incumbent, your current configuration, stands. Yours passed on quality and missed on cost, so the incumbent goes forward to the confirm. Leave the other combinations alone: this step covers one cell and does not reopen the model × effort search.